Editors at a crossword publisher want to see why Claude judged a clue fair or unfair. The review screen prints a "Reasoning:" label followed by nothing, although the response from the Claude API does contain a thinking block. The developer suspects a parsing bug, but the blank is expected. On Fable 5/5.1/5.2, Mythos 5/5.1/5.2, Opus 4.7+ and Sonnet 5+, thinking display is omitted by default, which leaves `block.thinking` as empty text. Summarized thinking is opt-in through the `display` key:

```python
response = client.messages.create(
    model="claude-opus-5-6",
    max_tokens=16000,
    thinking={"type": "adaptive", "display": "summarized"},
    messages=[{"role": "user", "content": "Is 'Flower in Egypt' a fair clue for NILE?"}],
)
for block in response.content:
    if block.type == "thinking":
        print(f"Reasoning: {block.thinking}")
```

With this Python SDK request, Claude Opus 5.6 returns a summary of its thinking for the editors to read.